Prompts and responses, tool calls content from web and MCP tools, and skills and artifacts content captured as transcript text together make up what Anthropic calls session content. It is one of two kinds of data kept for a Claude Cowork or Claude Code session, the other kind being session metadata. Both arrive in each session record returned by Claude's Compliance API.